File access alone is enough for the core features, so every connector is optional. Users who want more can link Slack, store documents in Google Drive, SharePoint or Box, do legal research through CourtListener or Descrybe, and do patent research through Solve Intelligence. For IP management, the supported systems are Anaqua, CPA Global, PatSnap and Clarivate. These are the integrations that ip-legal, the intellectual property plugin in Anthropic's claude-for-legal GitHub repository, names during its setup interview.